**Q: Claude Tag used to chime in a lot in our channel, and now it rarely does. Nobody touched the settings. To be fair, we mostly scrolled past its comments. Could that be related?**

It could be. Claude Tag records in channel memory whether people in the channel act on its unprompted replies or ignore them, and it replies less in a channel that ignores them. Unprompted replies are the ones Claude posts on messages where nobody tagged it.

If you want more of them, tell Claude in the channel which kinds of untagged messages to answer and ask it to remember. That instruction is saved to channel memory too. For any single message, including `@Claude` still guarantees a reply.